**Browser use pricing and the default toolset definition**

Browser use on the Claude API is priced under standard tool use pricing. The entry below, with its default members, adds about 6,600 input tokens to a request. On Claude Sonnet 5 the figure is about 6,670, and on every other supported model it is about 6,610. Those tokens pay for the member tool definitions together with the tool use system prompt.

```json
{ "type": "browser_toolset_20260801" }
```